**Q: I care about which third-party types leak through a library's interface. My understanding is that the `anthropic` Rust crate exposes only a short, fixed set unless I enable features. True?**

True. The CLAUDE.md of anthropics/anthropic-sdk-rust, the repository of Anthropic's Rust client library for the Claude API, lists six crates whose types appear in the public API: `http`, `http-body`, `bytes`, `serde`, `serde_json` and `futures-core`.

A type of any other crate appears only behind a Cargo feature. With that feature off, the type is not part of the public API that your program sees.